A script author might want to test whether the Claude Platform `ant` CLI is ready to authenticate by running a command and branching on its exit code. The CLI's status command is unsuited to that, since it describes the selected credential source, profile and workspace without carrying out a health check. For this reason, scripts should not depend on the exit status of `ant auth status`.